The structured outputs feature of the Claude API makes the response text from Claude Sonnet 5.5 JSON that matches the schema you supply, leaving nothing to parse out. Use it wherever it is available. One consequence matters for reasoning tasks such as totaling figures: the text has room for the JSON only, so thinking is the sole place where Claude Sonnet 5.5 can work through the problem. If it skips thinking, its answers on those tasks can be less accurate.